**Splitting add-in usage between Microsoft and Google apps**

*How do the spreadsheet, document, and slide add-ins appear in Compliance API session data?*

They share a prefix in the `product_surface` field of local sessions, the family of Claude Enterprise sessions that includes these add-ins.

Claude for Microsoft 365 uses `office_agents/excel`, `office_agents/powerpoint`, `office_agents/word`, and `office_agents/outlook`. The Claude add-ins for Google apps use `office_agents/google_docs`, `office_agents/google_sheets`, and `office_agents/google_slides`.

Give the bare value `office_agents` a third bucket of its own. It means the app was not recorded, and the session could come from either family. No other part of the response identifies the product, so counting those sessions as Claude for Microsoft 365 would be a guess.